Some platforms offer no mid-conversation system messages, and some harnesses cannot insert a progress reminder between tool calls. Developers in either position can still reduce the quiet periods of Claude Fable 5.2. Anthropic found that one standing instruction removed most long silent stretches on workflow automation tasks. The instruction belongs in the system prompt and reads: "Every few tool calls, give the user a one-line update on where things stand."